**Decision Guide: Matching a Symptom to a Cause in Zoom Video SDK React Native**

The Zoom plugin, a partner-built Claude plugin in the anthropics/knowledge-work-plugins repository, ships a preflight runbook for Zoom Video SDK apps on React Native. Its fast decision tree maps three symptoms to likely causes.

| Symptom | Where the runbook points |
|---|---|
| Join fails immediately | An invalid or expired token, or a session field mismatch |
| Media state is stuck | A listener binding or ordering issue, or a permission or device problem |
| Behavior is inconsistent after an update | A version mismatch between the wrapper and the native SDK |

**When the join fails at once.** Both suspects are covered by the runbook's credentials check. The token is a session JWT that the backend generates, and the Video SDK app credentials (SDK Key and Secret) are kept server-side. The session fields are `sessionName`, `userName` and role type, and the runbook wants all three resolved before the app joins.

**When media state does not move.** Two families of cause are named. One concerns the event listeners, specifically how they are bound and in what order. The other concerns permissions or devices.

**When the trouble followed an update.** The wrapper and the native SDK may be at versions that do not match. A related warning appears near the top of the runbook: SDK and API names can drift by version. Its advice is to validate current names against the docs or the raw-docs before release. The official documentation it lists includes https://developers.zoom.us/docs/video-sdk/react-native/, and the raw docs in the repository include `raw-docs/developers.zoom.us/docs/video-sdk/react-native/`.